# Questions and Answers: Monitors, Coverage and Tools in the Bronto Connector

*What kinds of monitor can Claude create in Bronto?*
Through the Bronto connector, which gives Claude access to live telemetry in the Bronto observability platform, Claude can create threshold monitors and no-data monitors. An AI investigation prompt is optional. Bronto's listing presents this as a way to take the query that revealed a problem and have the problem caught automatically the next time.

*Could a new monitor page someone by surprise?*
No. Every monitor is created muted, and nothing pages anyone until the user has reviewed it in Bronto.

*What about monitors that already exist?*
Claude can run a health check on them to identify any that have silently stopped working.

*Can Claude show what is not being watched?*
Yes. Users can ask which datasets ingest data without being monitored, which receive heavy ingestion yet are never searched, which have gone stale, and where errors cluster. The listing states the capability this way: "Audit per-dataset monitoring, search, and ingestion coverage, and pull org-wide error summaries at no search cost."

*Which tools does the connector expose?*
The Claude marketplace listing shows 16:

```
create_monitor
create_saved_search
get_all_datasets_keys
get_coverage
get_datasets
get_datasets_by_name
get_error_summary
get_key_values
get_keys
get_saved_searches
get_usage
run_saved_search
search_logs
search_monitors
timeseries
validate_monitors
```

Three of these names refer to monitors: `create_monitor`, `search_monitors` and `validate_monitors`. Three refer to saved searches: `create_saved_search`, `get_saved_searches` and `run_saved_search`.